**Q: Two different `input_tokens` values show up in a single streamed Claude response that used web search. Bug, or expected?**

A Messages API stream can report `usage` in both the opening `message_start` event and the final `message_delta` event, and with web search the two input counts can differ. Anthropic's own example, a New York City weather question sent to `claude-opus-5-6` with the `web_search_20250305` tool, shows `input_tokens` of 2679 in `message_start` and 10682 in the final `message_delta`. That request ran one search.

The count at the start of a web search stream can therefore be lower than the count at the end. Code that records only the `message_start` figure would have logged 2679 for that request, so read `usage` from the final `message_delta` event as well.